An operations director is about to move years of inventory records into a hosted platform and asks how she would get them back if the company switches vendors. The saas-msa-review skill in Anthropic's claude-for-legal commercial-legal plugin frames that as a matter of "When (not if)" the customer leaves.

Its data portability and exit check covers export format (open/standard, proprietary-but-documented, or "commercially reasonable"), export availability (self-serve anytime, on request during term, or only at termination), the days of post-termination access, export cost (free, T&M, per-GB or per-record), and deletion certification (certified on request, none, or vendor retains derivatives). Each is compared with the team's CLAUDE.md playbook. If the vendor keeps "anonymized" or "aggregated" derivatives, the skill treats that as a material position: Claude is to confirm the team's stance and flag it either way.